Supplying the Anthropic API key to the Claude Code Agent demo is a manual task that follows `cdk deploy`. The operator takes the secret's ARN from the stack outputs and writes the key into AWS Secrets Manager:

```bash
aws secretsmanager put-secret-value --secret-id <AnthropicApiKeySecretArn> --secret-string "your-api-key-here"
```

Here `<AnthropicApiKeySecretArn>` stands for the output value and `your-api-key-here` stands for the real key. The secret being filled is the one created by the AWS CDK stack in the archived repository anthropics/riv2025-long-horizon-coding-agent-demo.